**Which settings did an update to a Claude Code agent include?**

An administrator reviewing configuration changes to Claude Code agents needs two things: which agent was updated and which settings the update covered. The Compliance API activity feed at `GET /v1/compliance/activities` supplies both in one record. The agent is given by `agent_id`, a value like "cagt_01HX...". The settings are given by name in an array called `updated_fields`, with entries such as "guest_policy", "display_name" and "system_prompt_addendum". Records of this kind have the type `ccr_agent_updated`.